**I'm the admin for our tenant and assumed a single listing would install Claude in all four Office apps. Is that correct?**

Not quite, because there are two listings. Admins can install the Claude add-ins for Microsoft 365 from the Microsoft 365 admin center, where one listing covers Excel, PowerPoint, and Word and another listing covers Outlook. An admin who wants Claude in all four applications therefore needs both.

Anthropic gave these instructions in its December 16, 2026 post "Advancing Claude for Microsoft 365," the announcement that made Claude for Outlook generally available on all paid plans. For help with planning a rollout, Anthropic suggests talking to its sales team.